A small team sells a contract-drafting tool, and its largest users keep asking the same thing: they already have Claude accounts with Anthropic, so why can't the tool's AI usage go on those bills? The team has been exporting token counts to a spreadsheet and sending invoices by hand.

Linked billing, a beta feature on the Claude API, removes that step. It lets the product's customers pay for the Claude usage inside the product through their own Claude organization. A customer links its organization to the team's app a single time. From that point, the team decides who pays on every Claude API request, either itself or the customer. Who pays is settled per request rather than per account, so linking doesn't force all of a customer's traffic onto the customer's bill.